**Keeping fast mode through a model change**

Fast mode, billed at premium prices, doesn't carry over by itself when a Claude Managed Agents (beta) agent is updated to a new model. The update replaces the whole `model` value, so an agent that was running fast ends up at `"standard"` unless the request asks for fast mode again. On a new model that supports it, the way to ask is to set `speed` to `"fast"` in the `model` object, alongside the model's ID.